**Q: I thought `/model` in Claude Code only changed the current session and that `d` saved a default. My picks now carry over to new sessions. What happened?**

That was the behavior introduced in Claude Code 2.1.144 (May 19, 2026), and 2.1.153 (May 28, 2026) reversed it. With 2.1.153, `/model` began saving the selected model as the default for new sessions, matching the IDE. To switch models for the current session only, press `s` in the model picker.

The `s` action replaced the old `d` action, so the keybinding name changed too. Anyone who had customized `modelPicker:setAsDefault` in keybindings.json had to rename it to `modelPicker:thisSessionOnly`.